Questions about churn map to `churn_summary` and `churned_subscribers`; cohort questions map to `cohorts` and `cohorts_summary`; subscriber and customer numbers map to `customer_count` and `free_and_paid_subscriber_movements`. Two further tools, `cfl_reference` and `cfl_reference_for_plan_filters`, serve as references. Every one of these names appears in the tool list of the ChartMogul plugin on the Claude marketplace.